**Q: `session.status_idled` means my Claude Managed Agents run is finished, right? My handler closes the job whenever it arrives.**

Not always. That webhook fires when the agent is done and also when it is waiting on a tool result. Your handler has to list the session's events and look for an `agent.custom_tool_use` event with no result yet, such as a call to a custom `escalate` tool that asks for human review. With the Anthropic Python SDK:

```python
events = client.beta.sessions.events.list(session_id=session_id)
pending = [
    e for e in events.data
    if e.type == "agent.custom_tool_use" and e.name == "escalate"
    and not has_result(events, e.id)
]
if pending:
    for tu in pending:
        enqueue_for_review(session_id, tu.id, tu.input)
else:
    finalize_run(session_id)
```

Queue pending calls for review, and finalize only when none remain. `has_result`, `enqueue_for_review` and `finalize_run` are functions you write.